Frustrated by a charge for his paid Claude plan, a wedding photographer challenged it with his bank. A day later he also asked the Claude Support team for a refund, hoping one route would finish faster. The two routes can't run together.

The Claude Support team can't process a refund while a payment dispute is pending, because the disputed funds are pulled back immediately. He has two options:

- Keep working with his bank until the dispute is resolved.
- Withdraw the bank dispute, which allows the Support team to process a refund.

As long as the dispute stays open, the refund request with Claude Support can't move forward, so he needs to decide which of the two paths to follow.